A product manager must set a first-quarter target for a new internal automation tool and would like to see how someone else's early targets held up. Delivery Hero's Herogen, an autonomous software delivery agent, offers a documented case. A Claude customer case study reports that the Herogen team shipped an MVP (minimum viable product) with a single merged pull request in Q4 2025. The goal for Q1 2026 was 100 merged pull requests. According to Rodrigue Schäfer, Delivery Hero's Vice President of Platform, the team met that number before Herogen went GA, or generally available, in February. It raised the bar twice: "Then we set 500, met that, doubled to 1,000, met that. We ended the quarter at 18 times the original goal." These figures are Schäfer's account of Herogen's results at Delivery Hero.